**Reference notes: the Celigo plugin's authoring commands**

Among the slash commands of the Celigo plugin, which appears in the Claude marketplace, are these six:

```
/celigo-handlebars
/celigo-mapping
/celigo-plan-integration
/celigo-review-config
/celigo-sql
/celigo-troubleshoot
```

Three of the six write a particular piece of a Celigo integration: an expression, a field mapping, or SQL.

*/celigo-handlebars* works on a Celigo Handlebars expression. It can author a new expression or debug an existing one, and it does so using the helper catalog. Six kinds of expression are named for it: mapping, HTTP body, SQL, URI, filter, and file path.

*/celigo-mapping* produces a Celigo field mapping, for Mapper 2.0 / Transformation 2.0. Extracts, lookups, conditionals, and response mapping fall within what it builds.

*/celigo-sql* writes the SQL for a Celigo RDBMS export or import. It uses the right dialect for Snowflake, SQL Server, Postgres, MySQL, Oracle, or BigQuery, along with Handlebars.

The three overlap through Handlebars. SQL written by /celigo-sql includes Handlebars, and both SQL and mapping appear in the list of expression types that /celigo-handlebars handles. A user who wants SQL for a Snowflake export has /celigo-sql for that task, while a user whose problem is one faulty Handlebars expression in a filter or a file path has /celigo-handlebars.